"Assuming Hook Order" is a common pitfall named in the advanced reference of plugin-dev's hook-development skill for Claude Code. It describes a design in which one hook saves state and a second hook reads it, which depends on the two running in a specific sequence. Hooks run in parallel, so the design can fail.

```bash
# BAD: Assumes hooks run in specific order
# Hook 1 saves state, Hook 2 reads it
# This can fail because hooks run in parallel!
```